**Dropping a binary payload that has no value for analysis**

Not every blob passing through a Claude-powered app helps explain why an eval case passed or failed. In eval hill-climbing, where transcripts are studied each round to choose a change, the normal treatment is to write non-text content to a sidecar file and reference it from the trace. Discarding it is the exception, reserved for payloads that really aren't worth storing. In that situation the trace carries only a small marker at that point, such as `<[binary: 12kB]>`, known as a bare placeholder.